**Evaluation in "Knowledge graph construction with Claude"**

The Claude Cookbook guide "Knowledge graph construction with Claude" includes a way to measure extraction quality. Extracted results are compared with a gold set, a reference set of correct answers, and scored with precision and recall. The guide also reasons about the cost/quality tradeoff between Haiku and Sonnet, the two model families it uses, specifically `claude-haiku-5-5` and `claude-sonnet-5-5`.